**Q: I've written a few Claude Code plugins by copying others, so let me check: metadata goes in a hidden `.claude-plugin` folder and the docs sit at the top level?**

Yes. In the standard Claude Code plugin structure, the metadata file is `plugin.json`, and it lives in a `.claude-plugin/` directory inside the plugin's folder. The plugin's documentation is a `README.md` at the plugin root, beside that directory rather than inside it:

```
plugin-name/
├── .claude-plugin/
│   └── plugin.json          # Plugin metadata
└── README.md                # Plugin documentation
```

The full path to the metadata, relative to the plugin's folder, is therefore `.claude-plugin/plugin.json`. The other standard entries, such as `commands/`, `agents/`, `skills/`, `hooks/` and `.mcp.json`, are marked optional.